**Before we switch on Claude ticket routing, is there anything we should record now so that we can compare later?**

Capture two baselines, because two success criteria are stated as change after the new routing system goes in.

Agent productivity is tracked as tickets resolved per agent per day or hour, and the aim is a 10–20 percent improvement. An agent resolving 20 tickets a day would move to 22–24.

Cost per ticket is the average cost of resolving each support ticket. Many organizations aim to cut it by 10–15 percent after putting improved routing in place, although cost benchmarks vary widely. Efficient routing should help bring this cost down over time.